# Demo script: showing a live multiagent session to your team

*Presenter notes for a five-minute screen share of Claude Managed Agents (beta). The presenter needs Developer or Admin access to use the session viewer.*

**0:00, terminal.** Say: "The `ant` CLI has a command, `ant beta:sessions connect`. With it I can follow this session right here in the terminal, or open the same viewer that the Claude Console has. I'll use the viewer."

**1:00, timeline minimap.** Zoom in and out. Say: "Each thread in a multiagent session gets its own lane. Selecting a lane shows me that thread."

**2:00, Inspector.** Drag the edge of the side panel to show that it resizes, and name its five tabs: Session, Events, Tools, Resources, and Threads. Stay on Session. Say: "Here are the details and metadata, plus cumulative cost over time. This session has a budget, so spend against it shows too. That part appears when a budget is set."

**3:00, Threads tab.** Point out status, context size, and cost for every thread. Select one and read out its agent, model, context usage, and cost.

**3:45, Tools tab.** Say: "These are the tools our agents are configured with. For each I get call counts, failures, and median duration." Select a tool, show its calls, and jump to one in the transcript.

**4:30, Events tab.** Select a message that arrived during the demo and open its Deltas view. Say: "We can see this message's event deltas because it streamed while this page was open."